Claude Haiku 5.5 supports a single thinking mode, adaptive thinking, and that mode is on by default. A Claude API request can turn thinking off with the setting below, which is accepted at effort `high` or below.

```
thinking: {type: "disabled"}
```

The model's `effort` parameter spans the levels from `low` through `max`. Its default value is `medium`.